**`prefix_binding_mismatch`: then versus now**

A `prefix_binding_mismatch` entry in `input_transformations` (Claude API, beta header `thinking-binding-controls-2026-08-01`) means the content before a thinking block differs from what the block recorded. Trace it by comparing `system`, `tools`, and `messages` up to the first entry's `path` against the conversation as it stood when that block was produced. When the array lists every block, look at `system` and `tools` first. With no request logs, resend with `prefix_mismatch_behavior` set to `"error"` and read the sentence about what differs, if the error has one.